**Q: Which edits to an async tools conversation with Claude can fail the preserved thinking prefix check?**

These edits are known examples, and the list isn't exhaustive:

* Adding the wait tool entry, or editing it.
* Editing a result that comes before a response containing a thinking block.
* After a compaction summary, dropping or editing a call that was still running at that point, or dropping or editing that call's latest result before the summary.

Appending is safe by comparison. Running results and late results, which report on an async call while it runs or after the conversation has moved on, are new content at the end and pass the check. In the Messages API, the outcome of a failed prefix check depends on which model handles the request.